**Nobody has edited our invoice-checking Agent Skill in months. Why would I bother running its evals again?**

An unchanged Skill can still drift, because the things around it move. Workflows evolve and so do models, and either can produce drift or regressions in a Skill whose files are untouched. Rerunning evaluations periodically is how you detect that. It's one of three monitoring duties for a deployed Skill; the other two are tracking usage patterns and collecting feedback from users. For the usage part, implement application-level logging of which Skills your requests include, since usage analytics aren't currently available through the Skills API. If the rerun shows declining scores, or the invoice workflow has changed, update the Skill.